The general techniques in Anthropic's "Prompting best practices" apply to current Claude models, including Claude 4.6 and later models and Claude Haiku 4.5, with one exception: a technique that names a model. Such a technique should be treated as measured on the named model. Before using it with another Claude model, test it against your own evaluations.